# Three sign-in fields that rest on the operator's judgment

Most fields in an `auth.issuers` entry describe an OpenID Connect issuer to a self-hosted Claude Managed Agents server. Three of them also depend on facts about the operator's organization, and each deserves a deliberate answer.

**Where do these tokens travel?** The required `audiences` field lists the values that may appear in a token's `aud` claim. Adding an application's client ID makes the server accept tokens that the application already holds. The server takes them from whoever presents one, so this is safe only for an application whose tokens go nowhere else.

**Who can obtain a token?** `default_role` gives a role to callers whose groups match none of the `roles` pairs. Setting it grants access to everyone able to get a token for the audience, so it fits only when all of those people should have access. An entry needs `roles`, `default_role`, or both, which means `roles` alone is enough. The groups are read from the claim that `groups_claim` names, `groups` by default.

**Does the identifier stay with one person?** The caller is identified by the claim in `subject_claim`, normally `sub`. Either claim field can reach into nested claims through a JSON Pointer, written with a leading `/`. When `subject_claim` names something other than `sub` or `oid`, `stable_subject` comes into play. Its default, `false`, causes agent tokens, the tokens that the server's agent identity feature issues, to omit `actor_sub` and `actor_iss`. Setting it to `true` states that the provider never changes a person's value and never gives it to someone else. The server does not check that statement. If a provider can reissue an `email` value to a new hire, for instance, `subject_claim: email` should keep `stable_subject` at `false`.